**Q: New to Claude Code. I have permission rules in my user settings, the repo has its own, and I sometimes pass flags on the command line. Does one set replace the others?**

No, they add up. By default, Claude Code combines the permission rules from every settings level together with the ones you pass as command line arguments, such as `--allowedTools` and `--disallowedTools`. The repository's rules don't wipe out your user-level rules, and flags don't discard what the settings files say.

There is one exception: allow rules that wait for workspace trust. For example, `permissions.allow` rules in a project's `.claude/settings.json` join the combined set only after you accept the trust dialog for that folder.